**Test Scenarios (plugin-dev, mcp-integration)**

"Test Scenarios" is the part of the mcp-integration tool-usage guide, in Anthropic's plugin-dev toolkit for Claude Code, that groups tests for commands using Model Context Protocol (MCP) tools into three kinds. Successful calls are tested by creating test data in the external service, running a command that queries it, and verifying the results. Error cases cover missing authentication, invalid parameters and non-existent resources, followed by a check for graceful error handling. Edge cases cover empty results, maximum results, special characters and concurrent access.